Halfway through connecting his company's order system to PandaDoc, a developer named Kwame hits a question about how one feature behaves. Down the hall, an office manager is stuck on how to configure a different setting. Neither wants to dig through help articles.

Both questions fall to the `pandadoc-documentation` skill, which is included in the PandaDoc plugin in the Claude marketplace. It answers PandaDoc product questions and developer questions alike. Its answers draw on two places: the current PandaDoc Help Center and the current developer documentation.

The plugin's listing says the skill is for cases where someone asks how a PandaDoc feature works or how to configure it. With the plugin added to Claude, Kwame and the office manager can each put their question to the assistant.